Writing `false` in one settings file doesn't lift Claude Code's write block if another file loaded by the session says `true`, because `false` counts the same as unset. This is why a repository may switch the block on for itself yet has no way to remove yours. To get rid of it, take the key out of every settings file that has it, then restart. The Boolean in question, `permissions.blockWritesOutsideWorkingDirectories`, can go in any settings file on v2.1.314 or later. In a cloud session it might not be applied, as the container running the file tools is itself the boundary.